**Q: Claude Code is strictly for programmers, correct? I don't write software, I just have lots of files on my computer to deal with.**

Not strictly. Claude Code is designed for developers, but it can be used for all kinds of file manipulation on your desktop, so your situation is within its reach. It is an agentic coding tool, which means it takes actions itself: Claude Code can directly edit files, run commands and create commits. For someone with a desktop full of files to manage, the ability to edit files and run commands is the relevant part, and the work doesn't have to be a software project.